Getting a verdict on a file ahead of storage works much like getting one on a conversation. Anthropic delivers a signed `POST` to the organization's HTTPS service, its AI security server, and stands by for a response or for the verdict timeout. Two conditions apply: a file check must cover the file, and the organization must have **Check files** on. This request is the file frame of Inference hooks (Claude Enterprise only), and its top-level `type` reads `"file"`.